**Q: Claude Code runner log says `RegisterRunner auth failed`. Meaning?**

Look at the environment secret. In a Claude Code self-hosted environment (public beta on Team and Enterprise plans), the runner prints a line containing `RegisterRunner auth failed` when the environment secret has been revoked or was mistyped.

So there are two questions to answer. Did someone revoke the secret that this runner uses? And does the value given to the runner exactly match the real secret, with no typing error? If the runner has exited right after starting several times in a row, stop and fix the secret before restarting it again, because a failed start repeats the same way on every restart. For guided diagnosis on the runner host, run the runner's doctor subcommand.